**Q: Can an MCP server's instructions really clash with a skill's? I suspect ours disagree on output format and that it matters.**

They can, and Anthropic warns about exactly this in its December 2025 article on skills and Model Context Protocol (MCP) servers. Builders who combine the two are told to watch for conflicting instructions. The article's example is an output format clash: if an MCP server says to return JSON and a skill says to format as markdown tables, Claude has to guess which one is right. Anthropic's advice is to divide responsibilities, letting MCP handle connectivity and letting skills handle presentation, sequencing and workflow logic. Under that division, how results are presented is the skill's decision.